Suppose a Claude Enterprise member is in two groups, each with its own custom role. One role grants a model and the other does not: the member can use it, as long as the organization has it enabled. If both roles grant a model but with different maximum effort levels, the higher one applies, bounded by the organization's cap. A stricter role therefore doesn't reduce what a more permissive role allows. These are the multiple-role rules of model access settings: additive model access and the highest effort cap.